**Q: Should I invent an "is a directory" message for when Claude aims a memory edit at a folder such as `/memories/clients`?**

You don't need one. In the Claude API memory tool (`memory_20250818`), the two editing commands, `str_replace` and `insert`, treat a directory path the same way as a missing file: the recommended behavior for your client-side handler is to return a "file does not exist" error in both situations.

The recommended wording differs slightly by command:

- `str_replace`: `"Error: The path {path} does not exist. Please provide a valid path."`
- `insert`: `"Error: The path {path} does not exist"`

An `insert` into `/memories/clients` would therefore get `Error: The path /memories/clients does not exist`. Put the message in the `content` of the `tool_result` block and set `is_error` to `true`.